**New to Claude Tag. If Claude should both read and change a repo, do I list it once for reading and again for writing?**

List it once. A Claude Tag Bundle, which grants Claude GitHub access where it's attached in Slack, keeps two lists. In the Claude Tag API (beta, Claude Enterprise organizations only), `repositories` is the write access list and `read_only_repositories` is the read-only list. Write access already includes reading, so a repository that Claude should change goes only in `repositories`. The two lists can't overlap anyway.

These fields let Claude write to an app repository and only read the documentation repository:

```json
{
  "repositories": ["acme/api"],
  "read_only_repositories": ["acme/docs"]
}
```